# How to Handle Errors While Populating a Pitch Deck

The pitch-deck skill, which belongs to the Pitch Agent plugin in Anthropic's financial-services GitHub repository, gives Claude a procedure for each of three problems that can arise while transferring data into an investment banking PowerPoint template.

## When PDF or image conversion fails

First, confirm that LibreOffice is installed:

```
which soffice
```

Next, try the alternative conversion command:

```
libreoffice --headless --convert-to pdf presentation.pptx
```

If that also fails, open the file manually in PowerPoint or LibreOffice and export it from there.

## When the source data is inconsistent or conflicting

1. Give priority to data explicitly provided in the task files.
2. Tell the user whenever data comes from elsewhere, such as a web search or an external document.
3. Document each discrepancy explicitly.
4. Add a footnote that explains which data source was chosen.

## When calculations differ from the source projections

1. Show the calculation methodology.
2. Note the discrepancy along with possible causes, for example a different base year or a different methodology.
3. Present both values if the difference is material.
4. Flag the issue to the user for resolution.

The two data procedures differ in what Claude can settle. Conflicting inputs come with a priority order, so Claude can choose a figure and record the choice in a footnote. A mismatch between Claude's own calculation and a projection goes to the user for resolution, with the method and the likely causes laid out.